The launch-your-agent skill from Anthropic gives Claude work to do while the v0 session, the first run on Claude Managed Agents, is in progress. Claude edits `agent-overview.html` in place: the status pill changes to live, IDs are dropped in as Console links, and a row is appended to the run log. It also drafts NEXT-DIRECTIONS, the plan for later versions, and seeds the memory store if one was planned.